**I'm typing the Claude Tag `sources` object as a map from setting name to one source. Any exceptions?**

There is one: `instructions`. Claude Tag joins the instruction text from every level (channel, workspace, Slack defaults), so the source for `instructions` is an array, even when it holds a single element:

```json
"instructions": [{ "type": "slack_default" }],
"environment_id": { "type": "default" }
```

In the sample response for a channel read with `include_inherited` set to `true`, the other five settings each have one source object: `enabled`, `model`, `environment_id`, `guest_policy` and `reply_mode`. Give `instructions` a list type and loop over it. The Claude Tag API is in beta, for Claude Enterprise organizations only.